**Q: I caught the start event for Claude's web search call in the stream, but there's no query in it. Where does the query text come from?**

It follows in a separate event. In a streamed Messages API response, the opening `content_block_start` event announces the call with a `server_tool_use` block holding its `id` and the name `web_search`. The query then comes in a `content_block_delta` event, whose delta has type `input_json_delta` and carries JSON text in `partial_json`:

```sse
event: content_block_start
data: {"type": "content_block_start", "index": 1, "content_block": {"type": "server_tool_use", "id": "srvtoolu_xyz789", "name": "web_search"}}

event: content_block_delta
data: {"type": "content_block_delta", "index": 1, "delta": {"type": "input_json_delta", "partial_json": "{\"query\":\"latest quantum computing breakthroughs 2025\"}"}}
```

Both events share `index` 1. Since `partial_json` is a string of JSON, parse it to reach the `query` value.